**Q: I've got five ideas for trying Claude in my lab work. How do I keep track of which ones pan out?**

Use the method from the Claude Academy course AI Fluency for Scientists (beta): ask Claude to add a file called "experiments" to your folder. It is a table with three columns (Experiment, Hypothesis, Results) and five rows, one for each experiment. Claude fills in the first two columns and leaves Results empty. You enter a result each time you try an experiment.

A made-up row looks like this:

| Experiment | Hypothesis | Results |
|---|---|---|
| Have Claude write a script that matches image files to plate maps. | Claude can save me two hours of matching by hand in every experiment. | |

Open the file afterward and confirm that all five rows are there.